**Two ways to switch on speed with Anthropic-managed Google Cloud**

Beatriz develops grading tools for a university that accesses Claude Code through Claude Models on Google Cloud (Anthropic managed). She wants quicker replies both while chatting through a bug and when firing off a single command.

Fast mode covers both, making supported models up to 2.5x faster at a higher cost per token. It needs Claude Code v2.1.352 or later on this provider, or v2.1.354 or later for Opus 5.6.

For interactive work, Beatriz runs `/fast` in each session. If her current model has no fast mode on this provider, the command switches her to Opus 5.5.

For non-interactive mode, she passes Opus 5.5 or later, or Fable 5.2, as `--model`, with fast mode in `--settings`:

```bash
claude -p "Summarize this project" --model claude-opus-5-5 --settings '{"fastMode": true}'
```

Saving `"fastMode": true` in user, project, local, or managed settings is ignored here.